**The `/v1/organizations/tunnels` route is still the right place for tunnel certificates, correct?**

A teammate showed me `/v1/organizations/tunnels/{tunnel_id}/certificates/{certificate_id}` a while back, so I was going to build our new MCP tunnel tooling on it.

**Answer:** That is out of date. The path your teammate showed you is the Get Tunnel Certificate endpoint of the Claude Admin API, and `/v1/tunnels` on the Claude API has superseded it. The Admin API endpoint is deprecated and will go away after a migration window. Since your tooling is new, point it at `/v1/tunnels`, sending the `anthropic-beta: mcp-tunnels-2026-06-22` header and a WIF token that carries the `workspace:manage_tunnels` scope.